**Q: I always assumed Cursor was built on Claude from day one. Wasn't it?**

No. Early on, the AI coding platform Cursor used other models by default, co-founder Michael Truell told Anthropic. The change came after a couple of team members went deep on evaluating the models on the market. They used three methods: offline evals, internal dogfooding (the team using the models itself), and A/B tests. According to Truell, they came back surprised: "Sonnet 3.5 was this big jump, and so we moved quickly on it." He described that move to Claude Sonnet 3.5 as the start of a multi-year run of improvements with each model since.